A solo developer building a recipe app wants the coding agent to keep working until the feature list is finished, without her checking after each reply and without writing any loop code.

Claude Code's built-in `/goal` command does this out of the box. It provides a generator/evaluator loop, in which one model does the work and another checks it. She sets a completion condition, and a separate fast model checks that condition after every turn until it is met. The README of the anthropics/cwc-long-running-agents repository gives this example, where `PROGRESS.md` is the agent's progress notes file:

```
/goal every feature in PROGRESS.md is implemented, committed, and its tests pass
```

The command works in interactive Claude Code, with `-p`, and in Remote Control.